**My manager wants a real Excel file, not something pasted from a chat. Will I have to copy Claude's answer over by hand?**

No copying is needed. When the file format itself matters, Claude creates the file. That covers cases such as a spreadsheet for Excel, a PDF that you plan to send on, or a deck to open in PowerPoint. Once the file exists, you can download it, open it in Google Drive, or open it in the app that owns that format. Plain text in the chat is Claude's default response, so ask for the thing you actually need, for example a spreadsheet for Excel.